# Decision guide: Cargo or MCPB for a Rust MCP server

An author of a Rust server for the Model Context Protocol (MCP) has two first-class ways to list it in the MCP Registry, which is currently in preview and may see breaking changes or data resets. The route is declared by `registryType` in the server's `server.json` file. The registry supports both routes and leaves the choice to the author.

| Question | Cargo | MCPB |
|---|---|---|
| `registryType` value | `cargo` | `mcpb` |
| What ships | Source | Prebuilt binary |
| Where it lives | crates.io | GitHub or GitLab Releases |
| What users need | Rust toolchain (`rustup`) | No toolchain |

**Choose Cargo if you prefer source distribution.** It is idiomatic for the Rust ecosystem and consistent with how Rust command-line tools are typically published. The cost falls on end users, who must have `rustup` in order to run `cargo install`. Native Cargo support was added so that authors with this preference are not pushed into packaging binaries as MCPB.

**Choose MCPB if your priority is "no Rust toolchain required."** Users receive an already compiled binary from a release.

If you pick Cargo, expect a different runtime model from npm, PyPI or NuGet. The user runs `cargo install <crate>` a single time, and the compiled binary lands on PATH at `~/.cargo/bin`. From then on, MCP clients start the server by its binary name. Nothing in Cargo plays the role of a per-invocation runner such as `npx` for npm, `uvx` for PyPI, or `dnx` for NuGet (.NET 10 SDK Preview 6+). For that reason the documented Cargo example of `server.json` deliberately has no `runtimeHint`.